An engineer building a support console for a bicycle retailer wants customer order history to appear in a side panel and to be added to the conversation whenever a ticket opens. She doesn't want this left to Claude's judgment. Her own code should determine when the data loads.

Resources, one of the three core primitives of a Model Context Protocol (MCP) server, fit this requirement because they are app-controlled. The application code decides when to fetch resource data and how to use it. The typical uses are UI elements and added context for conversations, which are the two things she has in mind.

She should serve the order history as an MCP resource and have the console fetch it when a ticket opens. A tool would not match, since Claude decides when tools are called.